**Why the web search setting doesn't unblock a website**

Several engineers complain that Claude won't open a vendor's changelog when they paste its address in Slack. Their admin, Dana, looks at the web search setting, sees that searching works, and can't understand why the link still fails.

In Claude Tag, which runs Claude in Slack, opening a URL is separate from searching. Claude opens a URL from the channel's sandbox, the isolated workspace where Claude runs, and that sandbox reaches only websites the organization's setup allows. The web search setting has no effect on which websites the sandbox can reach. Web search runs elsewhere, on Anthropic's servers.

Dana's fix is to allow the vendor's website in the organization's setup. After she has done so, the engineers retry the link, and if it is still blocked they start a fresh thread.